The host's `WorktreeCreate` hook, which by default creates the folder for a Claude Desktop SSH remote session with **Worktree** turned on (version 18.57950.1 or later, Linux host), isn't run in cases such as these:

* The hook comes from the project's `.claude/settings.json`.
* The device gets its configuration from the Enterprise Admin Console.
* The inference provider is the Claude API.
* Code sessions get `code` settings from a Claude apps gateway.

These are examples, and the list isn't exhaustive.